**New to this: how do I find where an Activity Feed event sits in the transparency log? Do I include that position when rebuilding the leaf?**

Look for the integer `transparency_log_leaf_index` on events from the Compliance API's `GET /v1/compliance/activities`. Only the two Access Transparency event types, `anthropic_access` and `cmek_preserve`, can have it, and they do whenever the event has a leaf, meaning an entry in the transparency log (beta). No other activity type ever includes the field.

Leave it out when you rebuild the leaf. The index is assigned at the moment the event is appended, and it is not among the fields the leaf is made from.